Kenji has just inherited the platform team's Claude setup from a colleague who moved to another project. The handover note gives an ID starting with `tdst_` and says only that traces go there. He needs to learn where the data is sent, what is in it, and whose traffic is included.

Calling the Claude API's Retrieve a Telemetry Destination endpoint, `GET /v1/organizations/telemetry_destinations/{destination_id}`, with that ID returns a `TelemetryDestination` object. The object describes an OpenTelemetry destination in four parts: an OTLP/HTTP endpoint, the request headers sent with every delivery to it, what the exported spans contain, and which workspaces it covers. In the example response Kenji will find fields such as `endpoint_url`, `header_names`, `traces` and `workspaces`, which line up with the questions that the handover note left open.